Across several enterprise deployments, Anthropic compared three commerce agent designs, and one consistently beat the other two on quality, often with lower cost and latency per task. The two it outperformed were a single prompt for everything and a set of subagents. The winning design kept per-domain modularity and context control while avoiding the cost of handoffs, since its instructions load into a main agent that already has the whole history. Anthropic's September 2, 2026 commerce agents guide identifies it as a single agent with agent skills.